**Can the lead hang forever waiting on a helper that never answers?**

A single wait cannot. In the Claude Cookbook's Python notebook "Multi-agent teams under latency pressure and budgets", the client-side `wait_for_message` tool blocks on the calling agent's event, which is set when a message arrives, for at most 90 seconds:

```python
try:
    await asyncio.wait_for(hub.event[name].wait(), timeout=90)
    out = "new messages below"
except TimeoutError:
    out = "no messages yet (waited 90s)"
```

After a timeout the agent gets that text as its tool result and takes another turn. The companion tool `send_message` gives feedback too. Its result lists the recipients that got the message, or says "no one", and adds a "not running" list for any recipient it could not deliver to, such as a helper that already finished.